The Claude Security plugin's continue-scan recipe, which resumes stopped scans in Claude Code, forbids Claude to add a git `safe.directory` entry, not even for a single call. Its stated reason is that the entry makes git apply the directory owner's `.git/config`, and that file can run commands. Claude is allowed to name the option to the user, but only together with the words "if you trust that owner".